**Is there a Claude Academy course for researchers, and how long does it take? I'd also like a certificate for my CV.**

Claude Academy offers AI Fluency for Scientists (beta), a structured program that teaches you how to approach your work in an AI-fluent way. It consists of 40 lessons and takes about 3 hours in total. On the CV point, plan accordingly: this course has no completion badge, so finishing all 40 lessons won't earn you one. The course is also still labeled beta.